Three behaviors of large language models in general share one explanation: content drops away without notice, a long document gets uneven attention, and a new session has no memory of the previous one. A model can attend only to what it currently holds, and that space has a hard edge. Claude Academy's "AI capabilities and limitations" course describes this space as the model's working memory and identifies it as the context window.